A legal operations manager knows that his company has its own rules on naming rivals in ads, and he wants a copy review to follow those house rules. The marketing-claims-review skill, part of the `product-legal` plugin in Anthropic's claude-for-legal repository, begins by loading company standards from the `## Marketing claims` section of this file:

```
~/.claude/plugins/config/claude-for-legal/product-legal/CLAUDE.md
```

Three things are read from it. The first is the comparative claims policy, which is allowed with substantiation, discouraged or never. The second is the substantiation standard, meaning what is required before a claim ships. The third is the list of common rejected claims, so that the review learns from history. The policy changes the result: if comparative claims are "never," the skill flags all of them, and if they are "allowed with substantiation," it checks for the substantiation.